**Is there any way to get music industry stats into Claude? A friend mentioned something called Viberate.**

Yes. Viberate music data is a plugin listed in the Claude marketplace on claude.com, and its purpose is to bring music industry data inside Claude. The listing sums up the scope in one line: "Music industry data inside Claude — artists, tracks, festivals, charts." Those four subjects show up in the names of the plugin's tools, such as `search_artists`, `search_tracks`, `search_festivals` and `get_track_chart`. The marketplace page for Viberate music data carries an "Add to Claude" link, which opens in a new tab.